**How the lite-parse tag scan survives reordered keys**

Some storage formats rearrange the keys of a JSON object, and Postgres `jsonb` is one of them. The Claude Agent SDK for Python's lite-parse tag scan still works on transcript entries that went through such a store, because `"type"` is moved to the front of each entry during re-serialization. That step is performed by the SDK's `*_from_store` read helpers. As a result, a `SessionStore` adapter such as the example `PostgresSessionStore` can return keys in `jsonb` order without breaking the scan.